# Anatomy of a memory version on Amazon Bedrock

A memory store keeps a history of the changes made to its memories, and each entry in that history is a memory version. The Claude API's beta List Memory Versions endpoint on Amazon Bedrock answers a successful call with status 200 and a JSON object made of a `data` array of versions and a `next_page` cursor. The cursor begins with `page_` and is `null` when the results are exhausted.

Every element of `data` carries `type: "memory_version"` and twelve further fields, which fall into five groups.

- **Identity:** `id`, `memory_id` and `memory_store_id`.
- **Content:** `content`, `content_sha256` and `content_size_bytes`.
- **Change:** `operation` and `path`.
- **Authorship:** `created_at` and `created_by`.
- **Redaction:** `redacted_at` and `redacted_by`.

The three identity fields can be told apart by prefix. A version's own ID starts with `memver_`, the memory that it belongs to starts with `mem_`, and the containing store starts with `memstore_`.

This excerpt from Anthropic's example response shows several of the fields together:

```json
{
  "id": "memver_011CZkZBJq5dWxk9fVLNcPht",
  "memory_id": "mem_011CZkZ9X2dpNyB6YbtxvB6e",
  "memory_store_id": "memstore_01Wf3kQ8tZxB2mVr7HcJ4aNd",
  "operation": "created",
  "path": "/preferences/formatting.md",
  "redacted_at": null,
  "redacted_by": null,
  "type": "memory_version"
}
```

The `operation` value `created` marks the change that this version records; the other kinds are `modified` and `deleted`. The `path` looks like a file path and gives the memory's location at the time of the write. Both redaction fields are `null` here because nobody has redacted this version. On a redacted version, `path`, `content`, `content_sha256` and `content_size_bytes` are `null`, while `created_by` stays unchanged.